**Pending invitations and the Claude Enterprise seat limit**

Pending invitations, meaning invites that have not yet been accepted, count toward a Claude Enterprise organization's seat limit. Because of this, "Add member" can be unavailable even while seats show as available. There are two remedies: revoke the pending invitations that won't be accepted, or purchase additional seats. Members set to "No seat assigned" are not the cause, since they don't count toward the limit.